When a computer sleeps in the middle of a Code session in Claude Desktop, the work gets cut off. Version 1.25927.0, released 2026-08-04, handled this by picking such sessions back up on its own, a behavior called automatic resume. Seeing a banner with a Continue button means the app judged that resuming wasn't safe and left the step to the user. Continuing in the cloud is the alternative offered.